Time and detail get lost between planning and design, and lengthy security, compliance, brand or UX assessments still leave issues to surface later. Teams facing this can move away from a design doc written by an engineer with Claude and assessed separately for security, compliance and privacy impact. In the next step, Claude treats an accepted `intent.md` as its trigger, produces one `spec.md` for requirements and design, and applies the security, compliance and privacy teams' policies as it goes. Anthropic describes these as the Crawl and Walk levels of Design in "The path to an AI-native SDLC".